# Onboarding memo: your first week with our MCP tunnels

Welcome to the infrastructure group. You will help run our MCP tunnels on Claude Platform, so here is the background.

The feature is in research preview, and our organization requested access at claude.com/form/mcp-tunnels. A tunnel routes traffic to MCP servers running in our private network. It hosts nothing, which means a new project must have at least one MCP server running on our side.

Work on a tunnel happens in two places. In the Claude Console, we create the tunnel, register our CA certificate, retrieve the tunnel token, and attach the upstream MCP servers (the ones behind the tunnel) to an agent. In our own network, we run the tunnel stack, deployed with either Helm or Docker Compose.

Your account starts with the developer role. That lets you open the **MCP tunnels** page and read each tunnel's details, but you cannot change anything there. Creating or archiving a tunnel, rotating its token, and managing its certificates all take the admin role in the organization, so send those requests to an admin for now.

When you watch admins create tunnels, you may notice that their screens differ. An admin whose role can manage federation rules sees a **Set up programmatic access** toggle in the **Create tunnel** dialog box, switched off until someone turns it on. Programmatic access lets the stack handle its credentials through Workload Identity Federation. If the role lacks that permission, the Console puts a notice where the toggle would be, and the stack follows the manual credential flow. The other creation steps are identical in both cases.